**Decision guide: what will happen if I delete this External Storage?**

Ask these questions before calling Delete External Storage, the beta organization endpoint of the Claude API at `DELETE /v1/organizations/external_storage/{external_storage_id}`.

**Does an Enterprise Frontier Safeguards workspace policy list the storage as allowed storage?** If so, the storage can't be deleted while the listing remains. The error for this case is `external_storage_in_workspace_policy`, with HTTP status 400. The policy blocks deletion even for storage that would otherwise be removed immediately.

**Is the storage pending configuration, available, or active but never attached?** With no policy listing it, storage in any of these three situations is deleted at once. No other storage is. Everything else gets a 400 whose message tells you what to do next.

**Is the storage `active`, outside the never-attached case?** Expect `external_storage_in_use`, also with status 400. The delete doesn't erase the storage, and the message explains the next step.

**Is the storage `draining`?** The code is again `external_storage_in_use` and the storage isn't erased by this call, but the request can still have a lasting effect. It may start a removal that can't be undone, so send it only when you are ready to lose the storage. Afterward, get the storage and read `status.removal_started`. When that field is true, a later delete of the same storage finishes the removal.